An administrator at a consulting firm has routed Claude's page fetching through the firm's own server. Some laptops still run older versions, several engineers use Claude Code outside the app, and the contractor group was never given the server.

In Claude Desktop on 3P, the routing comes from `replacesBuiltinTools`, an object on one remote `managedMcpServers` entry that makes Claude's web fetch get every page through a tool of that MCP server. Administrators who set it should also list `WebFetch` in the `disabledBuiltinTools` key, which covers exactly those three cases: older versions, Claude Code outside the app, and groups without the server.

The help desk should know one side effect. Web fetch stops for anyone who was given this server and has it turned off, so the connector's switch is worth checking when a consultant says Claude no longer reads web pages.